# Fact sheet: availability, models and data retention for Claude Managed Agents cloud environments

In Claude Managed Agents, an environment defines the sandbox configuration in which an agent runs. This sheet collects what a team can check before writing any code.

**Release status.** The feature is in beta, under the beta header `managed-agents-2026-04-01`. Python code reaches it through `client.beta.environments` and `client.beta.sessions`.

**Platforms.** Three platforms carry the beta:

- Claude API
- Claude Platform on AWS
- Claude Models on Google Cloud (Anthropic managed)

**Models, grouped by family.**

| Family | Model IDs |
| --- | --- |
| Fable | `claude-fable-5-2`, `claude-fable-5-1`, `claude-fable-5` |
| Mythos | `claude-mythos-5-2`, `claude-mythos-5-1`, `claude-mythos-5`, `claude-mythos-preview` |
| Opus | `claude-opus-5-6`, `claude-opus-5-5`, `claude-opus-5`, `claude-opus-4-8`, `claude-opus-4-7`, `claude-opus-4-6`, `claude-opus-4-5-20251101` |
| Sonnet | `claude-sonnet-5-6`, `claude-sonnet-5-5`, `claude-sonnet-5`, `claude-sonnet-4-6` |
| Haiku | `claude-haiku-5-5`, `claude-haiku-4-5-20251001` |

**Kind of sandbox.** Setting `"type": "cloud"` in the environment's `config` object selects a cloud sandbox. Two fields tailor it: `packages` lists software to install, and `networking` governs outbound access. Teams that want sandboxes on infrastructure they operate themselves use self-hosted sandboxes.

**Data retention.** Claude Managed Agents does not qualify for zero data retention (ZDR). A session is a stateful resource, and its transcript remains until you delete it. There is a single exception to the ZDR rule: self-hosted Managed Agents under Legacy ZDR.